**I've used Terraform for years, but I want the mechanism here: why does re-applying the Claude Gateway module with the same image tag leave the old gateway version running?**

The module's README points to two behaviors that combine. First, Cloud Run resolves an image tag to a digest only at revision creation, so a revision stays on the digest it got when it was created. Second, an unchanged `image` attribute in Terraform means no new revision is created. If the tag is the same as before, the attribute is the same, there is no new revision, and the tag is never resolved again. The fix for Claude Gateway on Cloud Run is to build and push under a new tag and bump `image_tag`.